Handover notes for a live-auction bidding assistant list everything the outgoing developer changed to reduce Claude API spend. They are silent on what he considered and rejected, so his successor is about to investigate the same ideas again.

A cost-optimization report has a dedicated "Levers skipped" section for this gap. It names each cost lever that was deliberately passed over and gives the reason, so the next person does not reopen a settled decision. For this assistant, two entries would be the Batch API, skipped because a user is waiting on the response, and tool search with `defer_loading`, skipped because the schemas total under roughly 10K tokens, where the search step is overhead.

Levers dropped for platform availability belong in the same section. It sits after the proposed changes and before the next steps.